Projects created with the standalone Claude Science app on a remote server reach Claude by way of a local computer. Provided your institution's data policies permit it, you copy the **orgs** folder out of the app's data folder on the server to your own machine and select that copy at claude.ai/move-claude-science. The app has to be shut down on the server before the copy, which this command does:

```
claude-science stop
```